Claude Tag bills group DM work to the organization. When someone in a Slack group DM that includes Claude asks it to do a task, the usage is not charged to that person's seat. Billing here matches Slack channels, where the organization also pays. A one-to-one DM is the case that differs: when a user who has connected a Claude account messages `@Claude` directly, the usage bills to that user's seat.